Marisol, a financial analyst on Windows, keeps a quarterly dashboard at `\\finance01\reports\q3.html`. She asks Claude Code to publish it as an artifact, and the Artifact tool result comes back with this:

```text
Not published: that file is on a network share. Publish a file from this session's folders instead.
```

Claude Code prints this message when the file's path names a network host. On Windows, that means a `\\server\share` path that isn't under a mapped network drive passed at launch with `--add-dir`. Marisol started Claude Code without such a drive, so her path qualifies. A colleague on macOS or Linux would see the same refusal for an automount path such as `/net/<host>/page.html`. The message tells Claude to use a file from the session's own folders. If Marisol wants this exact dashboard published, she can copy it to a folder on a local disk and ask again.